**Q:** Am I right that Zoom RTMS has only one uncompressed audio format, and that the rest are compressed codecs?

**A:** Yes. Codecs are chosen from the `MEDIA_PAYLOAD_TYPE` enum, and the RTMS data types reference in the Zoom plugin (`partner-built/zoom-plugin` in anthropics/knowledge-work-plugins) lists four audio entries. Value 1, `L16`, is uncompressed PCM. The other three are all described as compressed audio: 2 is `G711`, 3 is `G722` and 4 is `OPUS`. Value 0 is `UNDEFINED`, and values 5 to 7 in the same enum are for video and screen share rather than audio. If your application wants uncompressed PCM from RTMS, 1 is the value to pick.